**Registering an organization's own bucket with the Claude API**

An organization that has a bucket in its own cloud account can register it with the Claude API, where such a bucket is called External Storage. After registration its status reads `pending_configuration`, and it gets verified at the later step of activation. The registering request is `POST /v1/organizations/external_storage`, found among the beta Organization endpoints under the name Create External Storage.